**Edits and deletions in Slack don't rewrite Claude's transcript**

Jonas, a sales analyst, pasted the wrong forecast into a Slack thread where Claude was working. He corrected one message, deleted another reply, and removed the spreadsheet, thinking this wiped the mistake from Claude's side.

Claude Tag keeps a session transcript at Anthropic, separate from Slack, and none of those actions removes content from it:

- **Edited message that Claude read**: Claude receives the edit as a note, and the transcript keeps both the earlier and the edited text.
- **Deleted reply**: nothing is removed from the transcript, and Claude isn't notified.
- **Deleted attached file**: the copy Claude took into the session stays with the session and its transcript.

Claude keeps responding in all three cases. Since it never hears about the deleted reply, Jonas posts a new message saying which figures to disregard.